# Help desk thread: a plugin listing that changed its error three times

*Internal thread at a company with several Claude Enterprise organizations under one parent. The caller is using the Plugins API, which inventories plugins.*

**Imani:** I'm calling `GET /v1/organizations/plugins` with our Compliance Access Key. Is that supported, or do I need another key?

**Platform desk:** It's supported if the key has `read:compliance_org_data`. That scope belongs to the Compliance API and covers organization metadata (names, types, roles, groups) and effective settings. While the Compliance API is on, it also opens every Plugins API `GET` endpoint. It permits neither writes nor marketplace validation. Your key has no organization of its own, so send `organization_id` on every call. Only a key created in an organization can omit it, and that key then reads its home organization.

**Imani:** I added `organization_id=retail-division` and got `400`.

**Platform desk:** The parameter wants the organization UUID from claude.ai's settings, or the `org_`-prefixed form. Any other value is rejected with `400`.

**Imani:** I pasted a UUID from our partner's setup guide. Now it's `404`.

**Platform desk:** That organization isn't under our parent. You'd also see `404` for an organization that is under it but doesn't have the API available.

**Imani:** The retail UUID worked yesterday. Today every request is `404`.

**Platform desk:** The Compliance API was turned off overnight. In that state a key with no organization of its own gets `404` on all requests. A colleague's key, which does have a home organization and holds `read:compliance_org_data` with neither `read:plugins` nor `read:org_audit`, is getting `400` on its `GET` calls for the same reason.